**We have a Rhizome AI Enterprise account. What exactly can we pull for Japan and China?**

For Japan's PMDA, Rhizome AI's Claude Marketplace listing names reviews, guidance, the Japanese Pharmacopoeia and jRCT/UMIN trials. The China NMPA/CDE entry is longer. It covers product reviews, CDE acceptances, guidance, regulations, announcements, consultations, clinical trials (including ChiCTR) and human genetic resources rules. Both countries belong to the 50+ additional databases that Rhizome says Enterprise accounts can search, and Rhizome states that all of those databases are translated to English. Trial data therefore appears on both sides, through jRCT/UMIN for Japan and through clinical trials including ChiCTR for China.